**Amendment 4: `Number.isInteger` as the dispatch**

Amendment 4 of the run1-toml difference report, in Anthropic's code-migration-kit-with-claude-code repository, proposed extending the int/float row of rulebook section S2 for the Python-to-TypeScript port of toml 0.10.2. It would codify one check for telling ints from floats:

```
Number.isInteger   // not isSafeInteger
```

The amendment also proposed declaring the known accepted losses, namely that integral floats render without `.0`. With the loss declared, the parity harness, which compares the port with the Python original, would normalize it, and translators would not each rediscover the problem.